**Q: We've written our own renderers before, so be honest: what do we gain and lose by letting the Zoom Video SDK draw video for us on Windows?**

That path is the Canvas API, and the Zoom plugin for Claude in Anthropic's knowledge-work-plugins repository lists six advantages for it. The plugin's Windows Video SDK page credits it with the best quality through hardware-accelerated rendering, no artifacts, and simple code, at 3 lines to subscribe. It also claims better performance, since there is no CPU-intensive YUV conversion. The SDK scales automatically when the window is resized, and aspect ratio handling is built in.

Three drawbacks are listed against those gains. The Canvas API gives no access to raw frames, it can't apply custom effects, and it can't process video for AI/ML.